**Q: Can a listener in the email-agent demo ask an AI to analyze a message and then tell me about it, or do I have to wire that up myself?**

Both abilities are already on the context. A listener in the email-agent demo (anthropics/claude-agent-sdk-demos) is an event-triggered TypeScript script, and the `ListenerContext` passed to it includes these members in the UI State and Components Specification:

```typescript
callAgent: (options: AgentOptions) => Promise<StructuredOutput>;
notify: (message: string) => void;
```

`callAgent` calls an AI agent and resolves to structured output. The Finance Email Tracker example gives it a `prompt`, a `schema` and a `model` to classify an email. `notify` sends a notification from a message string. It returns `void` rather than a promise, so unlike `callAgent` there is nothing to await.